A Claude sandbox whose network access is restricted may not create an external key config through the Claude API. Such an attempt at `POST /v1/organizations/external_keys` is answered with HTTP 403, and two routes work around it: run the request outside the sandbox, or use a sandbox whose network access is unrestricted. The response body identifies this case with `sandbox_egress_restricted` in `error.details.error_code`.